**Q: SSH URL for a GitHub Enterprise Server plugin marketplace in Claude Code: yes or no?**

Yes, provided the machine already trusts your GitHub Enterprise Server (GHES) host. The command looks like this, with your own hostname and repository path:

```bash
/plugin marketplace add git@github.example.com:platform/claude-plugins.git
```

The condition exists because Claude Code runs git non-interactively. It rejects an SSH connection to any host that is missing from the machine's `known_hosts` file, so the add fails on a machine where your GHES host isn't listed there.

To avoid the `known_hosts` requirement, use an HTTPS URL together with a git credential helper:

```bash
/plugin marketplace add https://github.example.com/platform/claude-plugins.git
```

HTTPS is the recommended form for GHES marketplaces. Claude Code's GHES support covers Team and Enterprise plans.